# Choosing credentials for an Anthropic upstream in the Claude apps gateway

An `upstreams` entry with `provider: anthropic` in `gateway.yaml` forwards inference to the Anthropic API, at `https://api.anthropic.com` unless `base_url` says otherwise. Its `auth` block can take three forms.

| Your situation | Field to use | What the gateway does |
| - | - | - |
| You have an API key from the Claude Console | `api_key` | Sends the `x-api-key` header |
| Your org issues short-lived tokens instead of long-lived API keys | `oauth_token` | Sends `Authorization: Bearer` |
| Your workload has an OIDC JWT and you want no static key or bearer | Workload Identity Federation fields | Exchanges the JWT for a short-lived bearer and refreshes it automatically |

**Pick `api_key` for the minimal setup.**

```yaml
upstreams:
  - provider: anthropic
    auth:
      api_key: ${ANTHROPIC_API_KEY}
```

**Pick `oauth_token` if you can restart on each refresh.** A typical value is `${file:/var/run/secrets/anthropic-oauth-token}`. The gateway loads that bearer a single time, at startup, so renewing it takes a remount of the secret followed by a restart.

**Pick Workload Identity Federation if the gateway should handle renewal.** Create a federation rule first, then mount the workload's OIDC JWT as a file. A Kubernetes projected service-account token or a CI platform's id-token both qualify. The `auth` block sets `federation_rule_id`, `organization_id` and `identity_token_file`, the last being a path such as `/var/run/secrets/anthropic/id-token`. Add `workspace_id` (`wrkspc_...`) when the rule covers more than one workspace, where it is required. You may also add `service_account_id` (`svac_...`) as an optional check on the expected target.